Last month, a wedding-planning marketplace froze one session of its vendor-outreach agent because the couple had postponed their event. That session should stay frozen, and the deployment is about to leave release 0.14.0.

The individual pause won't hold it. In self-hosted Claude Managed Agents, sessions that were paused individually in 0.14.0 can run again after an upgrade. To keep one stopped, the team pauses the session's agent, and it does so before upgrading.

The trade-off is scope. Pausing an agent stops all of that agent's sessions, so outreach for every other couple handled by the same agent halts too. The team lists which sessions it paused by hand in 0.14.0, notes the agent behind each one, and decides case by case whether keeping a session stopped is worth stopping its siblings.